**What exactly comes back in PHP after I send Claude a plain schema?**

*An object, an array, a string? I'd like to know before I write the code that saves it.*

You receive JSON text, and decoding it is your step. With Claude structured outputs and a raw schema (one passed as an array), the PHP SDK's `$message->content` contains an `\Anthropic\Messages\TextBlock`, and its `text` property holds the JSON. Once `$textBlock` points at that block:

```php
$contact = json_decode($textBlock->text, associative: true);
var_dump($contact['plan_interest']);   // string(10) "Enterprise"
var_dump($contact['demo_requested']);  // bool(true)
```

The `associative: true` argument produces a PHP array. Values keep their types: in this example, `plan_interest` was declared `string` in the schema and decodes to "Enterprise", while `demo_requested` was declared `boolean` and decodes to `true`.